**Q: For coordinate clicks in the Claude Messages API browser toolset, I assume x and y line up with a screenshot of the full viewport, counted from the top left. Correct?**

Correct. A `BrowserCoordinateTarget` is a point in the browser viewport expressed in viewport pixels, which is the same frame as a full-viewport screenshot. The `x` value counts pixels from the left edge of the viewport, and `y` counts pixels from the top edge. Both are numbers with a minimum of 0, so negative values are out of range. The object's `type` is `"coordinate"`. A point 200 pixels from the left and 50 pixels from the top is written as:

```json
{ "type": "coordinate", "x": 200, "y": 50 }
```